Two engineers at different plants need to talk through a problem while both refer to the same simulated equipment, and their lead would like the call to start inside the simulation tool itself. This is the industrial remote collaboration scenario in the Unreal Meeting SDK skill of the partner-built Zoom plugin for Claude, published in Anthropic's knowledge-work-plugins repository.

In this scenario, engineers join a Zoom meeting from an Unreal simulation app. Shared scene context accompanies the live meeting discussion, so the talk and the simulated scene travel together. For the interface, the Blueprint layer, which the skill treats as the low-code part of the Unreal project, drives the UI interactions. The lead's plan follows the same three points: join from the simulation app, share scene context during discussion, and build UI interactions in Blueprint.